A vending machine operator manages its fleet through an old admin console that arrives as a low-resolution video stream. No sharper capture exists, so the developer planned to answer every close-up request with a failure message.

On the Claude API, all 17 members of the computer use toolset, `computer_toolset_20260801`, are enabled by default, and that includes `zoom`, the full-resolution region capture. An environment that can't produce zoom images should withhold the member instead of leaving it on and returning errors. The `configs` parameter, keyed by member name, does this in the `tools` entry:

```json
{
  "type": "computer_toolset_20260801",
  "configs": { "zoom": { "enabled": false } }
}
```

Members left out of `configs` keep their defaults. The handler still needs a fallback: if Claude Opus 5.5 calls a member that is withheld or not implemented, the application returns a `tool_result` with `is_error: true` for that block.